Cloud platform support in Anthropic's Ruby SDK widened in April and May 2026. The Vertex EU region became available on 2026-04-10 in version 1.33.0, and resolution of AWS SSO configuration followed on 2026-05-06 in version 1.39.0. Ruby developers connecting to Claude Platform on AWS got a dedicated AWS client on 2026-05-11, in version 1.40.0.